**Restrictions on `--load-workers <n>`**

`--load-workers <n>` in the MCP Inspector CLI needs an HTTP or SSE server, since every worker process opens a session of its own. The value of `n` may be no larger than `--load-concurrency` or `--load-requests`. It is incompatible with stepped load, `--load-interval`, `--load-connections`, `--load-churn`, `--load-subscribe` and `--output`. The flag does not exist in mcpdo, the Inspector's daemon-backed client, because an mcpdo run takes place inside the daemon on the connection it holds.